**No errors, no alerts, only a feeling that our agent is invalidating Claude's earlier reasoning. Where would you begin?**

With only a suspicion and no Claude Code, capture the request bodies of one conversation and compare them in sequence. Pick a conversation that includes a compaction or a tool change, because plain turns don't reach the code that handles those.

Compare each body with the one before it, leaving out its new turns. What remains should be the same. Any difference there, in `system`, `tools`, or earlier messages, is a candidate for failing the prefix check, the Claude API's test that content before a thinking block is unchanged since Claude produced it. The check applies on models with preserved thinking, such as `claude-opus-5-5`.